Someone who wants every new Code session to open in the Verbose view, or in Thinking or Normal, can set that once, and the preference carries over between Claude Desktop and claude.ai. One way is to open a session's Transcript view menu and make the view in use the default; the other is Settings > Claude Code. Claude Desktop introduced this default transcript view setting in v1.52386.0 on 2026-09-10.